# `anthropic.content.truncated` on request spans and tool spans

`anthropic.content.truncated` becomes `true` when the Anthropic SDK or the Claude API shortens an OpenTelemetry span's content to fit the limit. In Full content mode, which exports prompts and responses, that limit defaults to 0.75 MB per span. What disappears depends on the span type. A request span loses its system prompt and earliest messages before anything else, whereas a tool span loses blocks from the end of the tool result.